A support lead shares an Anthropic workspace with several teams. She asks her developer whether a colleague could message the bot's finished conversation and have that text show up as a comment on a customer ticket.

In the Linear × Claude Managed Agents bridge quickstart (anthropics/claude-quickstarts), this is blocked by making the route signature single-use. A session carrying a valid `linear_route_sig`, the HMAC that proves the bridge created the reply route, can still receive another message from anyone with workspace credentials, and its next idle event would post their text into the issue.

So once the bridge has delivered the reply, or has decided it never will, it deletes `linear_route_sig` from the session metadata and refuses later idles. A retryable failure is treated differently: the signature stays in place so that the retry can still verify.